The anthropic-sdk-rust `CLAUDE.md` covers the case where PRs add changelog entries and `.version-manifest.json` lists several packages. Each package then has its own `CHANGELOG.md` and its own `.changelog/` directory, and a PR adds an entry to every package it changes. A release leaves out any package whose `.changelog/` holds no file. As a result, a change merged with the `skip-changelog` label ships only once another change has added an entry for that package.